# How to test a Claude Code Bash sandboxing policy before rollout

Bash sandboxing in Claude Code has the operating system limit where Claude's shell commands can write and which hosts they can reach. Organizations require it through managed settings, the policy an administrator deploys to company computers. Try the policy on one computer per platform before it goes further.

**Step 1: Check that the policy loaded.** At the Claude Code prompt, run:

```
/status
```

Find the `Setting sources` line. When the policy is in effect, that line lists `Enterprise managed settings`.

**Step 2: Try a write outside the project.** In a terminal, open a project folder that is not your home folder, then start Claude Code in manual permission mode:

```
claude --permission-mode manual
```

Ask Claude to run the following command, and approve it when prompted:

```
touch ~/sandbox-probe
```

Failure is the expected result, and the wording depends on the platform:

| Platform | Expected error |
| - | - |
| Linux | `Read-only file system` |
| WSL2 | `Read-only file system` |
| macOS | `Operation not permitted` |

**Step 3: Run the programs your teams use.** Exercise the real tools on each test computer. On macOS, include programs that write to the Keychain.

**Step 4: Fix failures in the policy.** When a program fails under the policy, look up its error in the Bash sandboxing troubleshooting guide for Claude Code and find the setting that matches it. Add that setting to your managed settings.